**Plugins from our repo seem stale. Where do I see whether the marketplace's latest pull worked?**

Fetch the marketplace from the Claude Enterprise Plugins API with `GET /v1/organizations/plugin_marketplaces/{marketplace_id}` (scope `read:plugins`) and read `sync_status`. It reports the outcome of the most recent synchronization as `success`, `in_progress`, or one of four failure values: `failed_content`, `failed_transient`, `failed_auth` and `failed_limits`.

The field can also be `null`, which means that no synchronization has been attempted yet. A marketplace whose `source` is `manual` is never synchronized, so its `sync_status` stays `null` permanently and does not signal a problem. Check `source` before you treat a `null` as something to investigate.